A legal operations manager dreads onboarding forms that make her reconstruct, from memory, a chart of who approves what, when that chart already sits in a shared document. The cold-start-interview skill in the product-legal plugin, part of Anthropic's claude-for-legal repository, tells Claude to assume such answers are already written down. Its examples are a company description, playbook, escalation matrix, style guide, handbook, jurisdiction list and matter portfolio.

Claude is to prompt for a link or a paste before asking the user to type from memory. For anything longer than a sentence, the default ask is: "Paste a link or a doc, or give me the short version."

The stated reason is that an interviewer who makes people re-type what they have already written "has failed the first job of an interviewer." The manager can supply her existing chart instead of rebuilding it.